**Same prompt, more tokens after moving to Claude Fable 5.1. Is this a bug?**

*We switched from Claude Opus 4.6 without touching our prompts, and the input token numbers jumped. Surely identical text means identical tokens?*

This is expected. Claude Fable 5, 5.1, and 5.2 and Claude Mythos 5, 5.1, and 5.2 use the tokenizer that arrived with Claude Opus 4.7. On these models, a prompt comes out roughly 30 percent higher in tokens than on models before Claude Opus 4.7, a group that includes Claude Opus 4.6. Treat 30 percent as an approximation, since the actual increase varies with the content. The higher numbers matter for your budget too: usage and billing on these six models follow this tokenizer's counts.